**Why a project isn't shared with colleagues in Claude for Government**

Two people at the same agency don't share a project after moving from Claude for Government Web. The reason is where the data lives: each person's conversations, projects, and files are kept on that person's device. Per-device storage is how Claude Desktop works when connected to Claude for Government, so a team that used a shared project in the web app has to replace it.